Alter Domus is a large financial services company in the EMEA region that administers private markets funds for asset managers and investors around the world. It runs the accounting, reporting and investor servicing behind each fund. According to Anthropic's customer case study, its more than 7,000 people spend much of their day reviewing, creating and editing documents, including capital calls, distribution notices, capital account statements and the policies that govern how each one is handled.